The Microsoft 365 connector for Claude Desktop is turned off from the **Microsoft 365** card on the Claude for Government Config page. An administrator clears both **Tenant ID** and **Client ID**, then saves the card, repeating this at each level where the card is set. The change is not immediate for everyone: members who already have Claude Desktop open keep the connector until the app relaunches.